**What do the fields in a `security-patterns.yaml` rule mean? Which regex flavor?**

In the Claude Code security-guidance plugin, each entry in `.claude/security-patterns.yaml` adds a rule to the string match that runs on each file edit:

```yaml
patterns:
  - rule_name: tenant_unfiltered_query
    regex: "\\.objects\\.all\\(\\)"
    reminder: "Multi-tenant code must filter by org_id."
```

`rule_name` is a string identifier shown in the warning. `reminder` is a string holding the warning text appended to Claude's context, capped at 1 KB. For the match itself, provide either `regex` or `substrings`. The `regex` field is a Python regex, written as a string and matched against the edited content. The `substrings` field is a list of literal substrings, such as `["sk_live_", "AKIA"]`.